**After our release, long support chats report far more preserved-thinking failures per request than short ones. Are long chats more broken?**

That number can't tell you. On the Claude API, the prefix check tests whether the conversation before a replayed `thinking` block is unchanged. Once an edit makes a block stale, that block fails again on each later request. One edit at turn 3 keeps producing entries at turn 4, turn 10 and turn 40, so an entries-per-request figure only rises as conversations get longer. Report two other things: how many conversations had a first break, and the turn where that first break happened. Those figures count each break once instead of counting its repeats.